**Does zero data retention cover Claude Managed Agents? And how long does a session's transcript stick around?**

In general it does not. Claude Managed Agents, a beta feature, is not eligible for zero data retention (ZDR). There is a single exception: self-hosted Managed Agents under Legacy ZDR. An environment with `type: cloud` is not self-hosted, so it falls outside that exception.

On transcripts, a Managed Agents session is a stateful resource. Its transcript persists until you delete it, which makes removal a step you take yourself. Each session running in a fresh, isolated Linux container does not change that; the transcript remains in place until your deletion.